An admin hooking a tool up to Claude Tag needs three pieces of information: which dedicated account to create for Claude, which credential to enter in the connect form, and which URL to allow. That URL goes in the field called **Allowed websites**. Claude Tag supplies these answers through its per-service connection guides, with one guide for each service it covers, so the admin picks the guide matching the tool being connected.